**Q: Who inside a company actually gets value from Pelanor? Finance only?**

Anthropic's case study on Pelanor, a FinOps platform for understanding cloud spending, names three groups that benefit from conversations with Claude on the platform. Finance teams can attribute costs to specific business outcomes. Engineers see the real cost impact of their code. Executives make informed decisions about infrastructure investments. The case study contrasts this with the situation under traditional tools, where it says finance teams made budget decisions blind, engineers deployed code without understanding its cost impact, and executives could not tie infrastructure spending to business outcomes.